**Saving the work on tool definitions**

Tool lists rarely change between requests, which makes them strong candidates for prompt caching with Claude on Amazon Bedrock. To have Claude store its processing of the definitions for follow-up requests, list every tool spec first and finish with one more dictionary, as this Python example with two date and time tools shows:

```python
tools = [
  {"toolSpec": add_duration_to_datetime_schema},
  {"toolSpec": get_current_datetime_schema},
  {"cachePoint": {"type": "default"}}
]
```

That last dictionary is the cache point, the marker that caches the work on everything ahead of it.